# Briefing: Connectors in Anthropic's Customer Support Plugin

**Subject.** The Customer Support plugin is part of the anthropics/knowledge-work-plugins repository on GitHub. It helps support teams triage tickets, research customer questions, draft responses, package escalations and write knowledge base articles. It is primarily designed for Cowork, Anthropic's agentic desktop application, and it works in Claude Code too.

**Scope of the connectors.** The tools that the plugin connects to fall into seven categories. In the plugin's files, each category is represented by its own placeholder: `~~chat`, `~~email`, `~~cloud storage`, `~~support platform`, `~~CRM`, `~~knowledge base` and `~~project tracker`. For every category, the plugin's CONNECTORS.md names the MCP servers that are included, and it has a separate column for other options.

**Email and cloud storage.** Two of the seven categories share one server. Microsoft 365 serves as the included server behind `~~email` and behind `~~cloud storage`. These are the only two categories for which the list of other options is empty.

**CRM.** The `~~CRM` placeholder has HubSpot as its included server. Two further products, Salesforce and Pipedrive, are given as other options for the category.

**Points to retain.**
- The number of connector categories is seven, with one placeholder for each.
- Microsoft 365 is included twice, for email and for cloud storage, with no alternatives named for either.
- A team that uses HubSpot as its CRM matches the included server, whereas a team that uses Salesforce or Pipedrive matches one of the listed alternatives.